**Reading exercise: three Compose services, two of them the tunnel stack**

The Compose file below runs the local MCP tunnels quickstart for Claude Platform. MCP tunnels, a research preview feature, let Claude call a private MCP server.

```yaml
services:
  mcp-proxy:
    image: us-docker.pkg.dev/anthropic-public-registry/images/mcp-proxy@sha256:d243d30642d39857a0579e465cb3b9bf3ae7c1141e83143bb6856777a31467a5
    volumes:
      - ./config/mcp-proxy.yaml:/etc/mcp-gateway/config.yaml:ro
      - ./data:/data:ro
    restart: unless-stopped

  cloudflared:
    image: cloudflare/cloudflared@sha256:0e56c13c7058fcef9c4f0e7d83372f82330548dbf8f8b366f3d8b506526d93b2
    command: tunnel --no-autoupdate run --url http://localhost:8080
    environment:
      - TUNNEL_TOKEN
    network_mode: "service:mcp-proxy"
    restart: unless-stopped

  hello-mcp:
    image: python:3.13-slim
    working_dir: /app
    volumes:
      - ./hello_server.py:/app/hello_server.py:ro
    command: sh -c "pip install --quiet mcp && python hello_server.py"
    restart: unless-stopped
```

**Task 1: identify the tunnel stack.** It is `mcp-proxy` and `cloudflared`. The third service, `hello-mcp`, is the sample MCP server running beside the stack, and Claude reaches it at `https://echo.<your-tunnel-domain>/mcp` once everything is running.

**Task 2: say how the images are versioned.** Both stack images are pinned by sha256 digest, whereas the sample server uses the tag `python:3.13-slim`.

**Task 3: locate the proxy's inputs.** Its configuration appears in the container at `/etc/mcp-gateway/config.yaml`, and the certificate directory `./data` appears at `/data`. The `:ro` suffix makes each mount read-only.

**Task 4: list what `cloudflared` is given.** It gets `TUNNEL_TOKEN`, the tunnel's token from the Claude Console, through the environment. Its command targets `http://localhost:8080` with `--no-autoupdate`, and its `network_mode` is `"service:mcp-proxy"`.

**Task 5: describe what `hello-mcp` executes.** It installs the `mcp` package and runs the Python script `hello_server.py`. That script begins with `from mcp.server import MCPServer`, builds `mcp = MCPServer("hello-server")`, registers a `hello` tool under `@mcp.tool()`, and starts serving with:

```python
mcp.run(transport="streamable-http", host="0.0.0.0", port=9000, stateless_http=True)
```